**Q: I already have a shell script that checks and logs tool calls. Now that Claude Code has mods, do I need to rewrite it in JavaScript?**

No. Blocking, allowing, or logging an event with a script you already have is the case for a settings hook. A settings hook is a shell command, HTTP request, or prompt that Claude Code runs on a lifecycle event, and you write it as a script plus a `settings.json` entry. It can decide whether a tool call or prompt goes ahead, change a tool call's arguments and result, and add context for Claude.

A mod, meaning plugin functions that run inside Claude Code's process, fits when you want a pane, a band above the prompt, a custom command, or to rewrite an event. Settings hooks can't draw in the interface.